**Plugin installs and invocations by day**

Two kinds of plugin usage, installation and invocation, are reported together on a per-plugin basis by the beta organization Analytics API on the Claude platform. A request covers one given day, and the response comes with pagination. The operation that provides this data is a GET request named Get Plugin Usage.

```
GET /v1/organizations/analytics/plugins
```